The manual-entry sheet is the output that the payroll-prep skill, part of Anthropic's Small Business plugin, produces when no payroll connector is present. It carries the same payroll data as the skill's run sheet, but laid out in the order the owner's payroll provider asks for it. The skill's format reference explains the aim: "so keying it in is transcription rather than translation."